**Beginner question: all I have is a file ID. How do I request that file with the Anthropic C# SDK, and why isn't the result a nice typed object?**

Put the ID in a `FileDownloadParams`, which is in the `Anthropic.Models.Files` namespace, and pass it to `client.Files.Download` on your `AnthropicClient`:

```csharp
using Anthropic.Models.Files;

FileDownloadParams parameters = new() { FileID = "file_id" };

var response = await client.Files.Download(parameters);
```

The property is spelled `FileID`, with both letters of "ID" in capitals.

You get an `HttpResponse` because `Download` is one of the SDK's binary-response methods. These exist for Claude API responses that shouldn't necessarily be parsed, such as non-JSON data, so the SDK returns the response without deserializing it into a model class.